**How long a multi-stage MCP Inspector load run lasts**

Ten seconds is the time each stage gets when an MCP Inspector load test steps or ramps through rising levels and no other length is given. Such a run cannot be limited by a total duration or a request count, so adding `--load-duration` or `--load-requests` is refused. Moving to the next stage does not reopen connections, since the ones opened at the start carry every stage. To lengthen or shorten the stages, pass a number of seconds to `--load-step-duration`.